# How to test Claude Code auto mode checks through an LLM gateway

In Claude Code's auto mode, started with `--permission-mode auto`, server-side checks review the actions Claude wants to take. An LLM gateway sits between Claude Code and the upstream model, so it can stop those checks from reaching a session. Typical symptoms are messages such as `this session isn't eligible` or `Auto mode can't check actions in this session`. An operator whose developers report either one should find out whether the server-side checks reach their sessions.

1. Use Claude Code v2.1.345 or later. Older versions can fail to notice a gateway that alters tool-use IDs.
2. Open the shell that an affected developer normally uses, and start a session through the gateway:

   ```bash
   claude --permission-mode auto
   ```
3. Before sending any prompt, run `/status` and note the **Auto mode server** row.
4. Ask Claude to run a shell command.
5. After the reply, run `/status` again and read the same row.

When the row says `Enabled` at both readings and the command ran, the gateway is returning `safeguard_results`, the response field the checks rely on. That result has two limits. The test exercises only streamed responses, so the gateway's non-streaming path needs its own check for the same fields. It also does not confirm the tool-use IDs; for those, compare a logged request and its response on both sides of the gateway.

Whenever you change a setting or a gateway rule, restart Claude Code and run the test again. Finish the fixes before February 16, 2027, the date when Claude Code's own classifier requests end.